**Q: I'm new to this plugin. What order of steps does the social-content-engine skill want for generating Canva designs?**

The skill, part of Anthropic's small-business plugin, sets five steps in its gotchas file:

1. Build the calendar.
2. Inventory every autofill field slot by slot.
3. Upload missing product images.
4. Confirm all field values with the owner.
5. Generate designs in parallel, with every field pre-populated.

Parallel generation is allowed, but only as the last step. The failure mode the file warns against is building the calendar and immediately firing all `POST /autofills` calls in parallel. In its example, half the designs return with empty image placeholders because the product photos weren't uploaded first.